For a playlist-description feature on the Claude API, the test script picks ten random tracks from each album collection, feeds them to the prompt in whatever order they load, and uses sampling settings left over from an early experiment. The developer wants to compare two prompts fairly.

A deterministic eval setup takes three steps, and each maps onto this script:

1. Pin seeds, so the same ten tracks are drawn on every run.
2. Sort anything whose order matters, here the track list that reaches the model or the grader (the scoring step).
3. Run with the sampling parameters intended for production, not the leftover experimental ones.

Unseeded randomness and unordered iteration add run-to-run variance that has no connection to the system being tested, which muddies the comparison between the two prompts.